Does your MCP gateway handle the signed JWTs that identify agents correctly? Self-hosted Claude Managed Agents includes a command that tries both valid and invalid tokens against the gateway and reports the gateway's answer to every request, one line each. Its outcome shows up in two places. Success gives exit code `0` and a line opening with `check-gateway: PASS`. Failure gives exit code `1`, and a line opening with `check-gateway:` says what went wrong. The command is `./cma-server check-gateway`.